**Tables in PDFs processed by Claude**

PDF support in the Claude API includes tables. When Claude processes a PDF, it can analyze and understand the tables in it along with their data relationships, meaning how the values in a table relate to one another. This is one of the ways Claude's handling of PDFs goes beyond simple text extraction. The PDF is sent in a document content block, and a text block in the same message can ask about a table's contents.